**Describing a document without fetching its text**

A data analyst is filling in a spreadsheet of documents held in Claude projects. She needs names, sizes and creation dates, and has no use for the text. "Get project document metadata" in the Claude Compliance API fits, because it returns metadata only, without the content body:

```
GET /v1/compliance/apps/projects/documents/{document_id}/metadata
```

Metadata here means facts about the document, such as `filename`, `size_bytes` and `created_at`, rather than what the document says. If one row later makes her curious about the wording, this response will not supply it. She then calls the sibling endpoint, which is the same path without `/metadata`, to fetch the text content:

```
GET /v1/compliance/apps/projects/documents/{document_id}
```